In the `anthropic_effective_spend_limits` data source of the Anthropic Terraform provider (in public beta), `user` is one of the nested variants of both `items.scope` and `items.source`. It has exactly one attribute, `user_id`, which is a read-only String. The value is the tagged ID of the member the spend limit applies to, and the description is the same for `items.scope.user` and for `items.source.user`.